**Decision guide: choosing a type and an audience in stakeholder-update**

Before drafting, the stakeholder-update skill in Anthropic's Product Management plugin has Claude ask two questions. The answers decide what the update contains.

**What prompts the update?**

- A regular check-in on progress, blockers and next steps calls for Weekly.
- A higher-level view of trends, milestones and strategic alignment calls for Monthly.
- A feature or product going out calls for Launch, which gives details and impact.
- An escalation, a pivot or a major decision calls for Ad-hoc, a one-off update.

**Who will read it?**

- Executives or leadership get something brief, high-level, outcome-focused and strategically framed.
- The engineering team gets technical detail, implementation context, blockers and decisions needed.
- Cross-functional partners get a focus on shared goals and dependencies.
- Customers or other external readers get benefits and clear timelines, free of internal jargon.
- The board gets a very concise update that is metrics-driven, strategic and risk-focused.

**What goes in?**

If you chose partners, the skill says to cover what is coming that affects them, what you need from them and by what deadline, decisions that impact their team, and areas open for input.

If you chose customers, the contents are what is new (framed as benefits), what is coming soon, known issues with workarounds, and how to provide feedback.

If the occasion is a launch, the announcement states what launched and why it matters. It then gives key details (scope, availability, limitations), success metrics, the rollout plan and feedback channels.